**Troubleshooting: Claude Science problems in an Enterprise organization after the app closed**

**Symptom: a member can't use the standalone Claude Science app.**
Enterprise access to the app ended on January 8, 2027, and access on other plans ended on December 16, 2026. Claude Science (beta) now runs in Claude, where members can use it once it is available for the organization and an admin turns it on.

**Symptom: members can't add their app work, and no admin has run Set up yet.**
Check **Allow members to add previous Claude Science app work**. In an Enterprise organization without HIPAA, FERPA, customer-managed encryption keys (CMEK), zero data retention for Claude Code, or an unsupported data and compliance configuration, the setting mirrors the choice made in the app until the first **Set up**, and is off if no choice was made. **Set up** has it on by default, so an admin who wants it off must turn it off there.

**Symptom: Set up is finished, but adding work is still blocked.**
With HIPAA or FERPA compliance, CMEK, or zero data retention for Claude Code, **Set up** leaves this setting alone. Turn it on manually in **Organization settings > Claude Science**.

**Symptom: the organization's data and compliance configuration isn't supported yet.**
If the setting is available, it remains off until an admin enables it.

**Symptom: SSH machines from the app aren't connected.**
This is expected. Where SSH is available, the organization's **SSH** setting carries over, but members connect each machine again. Enabling **Remote Control** isn't the fix, because it is a separate setting that can stay off while SSH is allowed.